# Flash cards: networking field names across the Managed Agents SDKs

These cards drill the Claude Managed Agents (beta) settings that control a cloud sandbox's outbound access. Start from the Python reference, which allows one API host plus MCP servers and package managers:

```python
client.beta.environments.create(
    name="api-access",
    config={
        "type": "cloud",
        "networking": {
            "type": "limited",
            "allowed_hosts": ["api.example.com"],
            "allow_mcp_servers": True,
            "allow_package_managers": True,
        },
    },
)
```

**Card 1. How is `allowed_hosts` spelled elsewhere?** Java and PHP write `allowedHosts`. C# and Go write `AllowedHosts`.

**Card 2. And `allow_package_managers`?** It follows the same split: `allowPackageManagers` in Java and PHP, `AllowPackageManagers` in C# and Go.

**Card 3. Which flag has four different spellings?** `allow_mcp_servers`. Java has `allowMcpServers`, PHP has `allowMCPServers`, C# has `AllowMcpServers`, and Go has `AllowMCPServers`.

**Card 4. What do C# and Go call `name`, `packages` and `networking`?** `Name`, `Packages` and `Networking`.

**Card 5. Do the two flags replace the host list?** No. They permit access beyond the hosts in `allowed_hosts`.

**Card 6. Do the flags help `web_search` or `web_fetch`?** No. Under `limited` networking those tools use only the hosts in `allowed_hosts`, and an empty list leaves them with nothing to return. A host listed for their sake is also open to the sandbox.

**Card 7. What restricts those two tools further?** `allowed_domains` or `blocked_domains`, set on the tool's entry in the agent toolset. Java and PHP use `allowedDomains` and `blockedDomains`; C# and Go use `AllowedDomains` and `BlockedDomains`. Self-hosted environments and `unrestricted` networking do not limit the tools.